**Q: Scribe batch jobs sit in the queue and never finish. Where do I look?**

The Scribe runbook in the partner-built Zoom plugin for Claude traces batch jobs that queue but never complete to storage auth, URI or webhook issues. Its storage and webhook checks cover each of these. Confirm that the batch input and output URIs are valid. For S3 mode, confirm that AWS or pre-signed access is set correctly. If you expect notifications, the webhook URL has to be public HTTPS. The same checklist has an item for Zoom Scribe's fast mode, which handles one short file: the file URL or upload path must resolve.